**Q: My mental model: no container memory limit means the most room for big threads. Does that hold for the event read limit in self-hosted Claude Managed Agents?**

Not against the limits below. The event read limit, the most bytes of one thread's events that the server reads into memory, follows the container's memory limit by default:

- No memory limit, the default for the Docker Compose `cma-server` container: 512 MiB
- 6 GiB memory limit: 1 GiB
- 10 GiB memory limit: 2 GiB

An uncapped Compose container therefore gets half the read limit of one capped at 6 GiB. To support longer sessions, set or raise the memory limit. Avoid increasing `limits.max_event_read_bytes` on its own, since that can run the server out of memory.